Once reports from several sub-agents are joined into one string, a reader needs to know which quarter's PDF each part came from. The Python code below solves this by surrounding every Claude Haiku 5.5 report with an XML tag carrying the quarter, taken from a file name like `FY23_Q4_Consolidated_Financial_Statements.pdf`:

```python
extracted_info += (
    '<info quarter="' + info[1].split("/")[-1].split("_")[1] + '">' + info[0] + "</info>\n"
)
```

Here `info` pairs a report with its PDF path. The output shows `<info quarter="Q4">…</info>` and then `<info quarter="Q3">…</info>`. The technique comes from the Claude Cookbook recipe "Using Haiku as a sub-agent".